A facilitator who runs design sprints wants group work to last exactly half an hour, with a visible clock and the freedom for people to step back into the main meeting. Her developer sets this up when opening the breakout rooms, Zoom's smaller participant groups, with `ZoomMtg.BreakoutRoom.openBreakoutRooms` in the Zoom Web SDK. The Breakout Rooms reference in the Zoom plugin (Anthropic's knowledge-work-plugins repository) shows the `options` object:

```javascript
ZoomMtg.BreakoutRoom.openBreakoutRooms({
  options: {
    isAutoJoinRoom: false,
    isBackToMainSessionEnabled: true,
    isTimerEnabled: true,
    timerDuration: 1800,
    needCountDown: true,
    waitSeconds: 60
  },
  success: (response) => console.log('Rooms opened:', response),
  error: (error) => console.error('Error:', error)
});
```

Setting `isAutoJoinRoom` to false lets participants choose. `isBackToMainSessionEnabled` allows returning to the main session. `isTimerEnabled` enables a countdown, and `needCountDown` shows it. `timerDuration` is measured in seconds, so 1800 gives the facilitator her 30 minutes. `waitSeconds` sets the wait before auto-join.